# Reading Claude Sonnet 5.5 transcripts: three patterns and what they mean

Logged conversations from the Claude API often explain a complaint faster than a rerun does. These three patterns come from documented Claude Sonnet 5.5 behavior.

**Empty `thinking` blocks between tool calls.** The model writes notes about its latest finding and next step. Brief ones are returned as `text`. Those longer than a sentence or two become progress-update `thinking` blocks, and under the default `thinking.display` they hold no text. An empty block in that position can therefore stand for a note that the user never saw.

**A statement about a fee or a rule with no search before it.** In chat and knowledge work, Claude Sonnet 5.5 sometimes draws on training knowledge although a web search would catch a change in what is allowed, required, or charged. Research and support products are the most exposed. Open the system prompt from the same log and delete phrases such as "only use tools when strictly necessary" or "minimize tool calls." If the product offers a search tool, follow that by adding:

```text
Use the search tool to check specifics that may have changed since your training, such as what is allowed, required, or charged, even when you feel confident. For researched work such as a report or a comparison, gather current sources rather than writing from your training knowledge.
```

**A remark that a tool result contained text posing as the user's message.** The model may go on to ignore the message or ask for confirmation. Claude Sonnet 5.5 is trained against indirect prompt injection (malicious instructions delivered through tool results or other content it reads), and it may have mistaken a real mid-task message for one. Check whether the message sat inside a `tool_result` block or in a mid-conversation system message directly after a tool result.